**Q: What is Replit, and how is it connected to Claude?**

Replit is an agentic software creation platform, meaning an AI agent does the building while the user describes the desired application in natural language. It uses Claude, Anthropic's model family, on Google Cloud's Agent Platform, with the goal of letting anyone build and deploy software applications without coding experience. Anthropic published a customer case study on the company titled "Replit democratizes software development with Claude on Google Cloud." That case study lists Replit's industry as software, its company size as small and its location as North America. It names the Claude Platform as the product Replit uses and Google as the partner.